**Route syntax for a Claude Enterprise MCP tunnel? Can I put `/mcp` on the end of the internal URL?**

No, leave the path off. A route maps a name to an MCP server inside your network, and its internal URL must take the form `scheme://host:port` with nothing after the port. The server's path, such as `/mcp`, goes in the URL of the custom connector that an Owner adds in claude.ai.

The name may contain lowercase letters, digits, and hyphens, which rules out capitals and underscores. The whole route fits on one line:

```yaml
docs: http://docs-mcp.example.corp:8080
```

Here `docs` is the name and the rest is the internal URL. The tunnel stack that you run requires a minimum of one route.